A fleet-maintenance assistant has two outside connections, one for parts and one for fuel logs. The developer wants to drop the fuel one from a live conversation and can't find a "remove" call.

In Claude Managed Agents (beta, header `managed-agents-2026-04-01`), updating a session's `tools` or `mcp_servers` is a full replacement: the array provided becomes the new value. Leaving an entry out removes it, whether by intent or by accident. To preserve what should stay, `GET` the session, modify the array, and `POST` it back. The session must be `idle` with no open workflow run.

In the Python SDK, with the fuel entries omitted:

```python
client.beta.sessions.update(
    session.id,
    agent={
        "tools": [
            {"type": "agent_toolset_20260401"},
            {"type": "mcp_toolset", "mcp_server_name": "parts"},
        ],
        "mcp_servers": [
            {"type": "url", "name": "parts", "url": "https://mcp.example.com/sse"}
        ],
    },
)
```